**How to Prepare, Lay Out and Document a Comps Sheet**

These steps follow the comps-analysis skill, which Anthropic publishes in the market-researcher plugin of its financial-services GitHub repository to guide Claude through a comparable company analysis.

**1. Settle four matters before building.** Define a peer group of truly comparable companies, alike in business model, scale and geography. Pick the period: LTM (last twelve months) smooths seasonality, while quarterly data shows trends. Fix the units upfront, since the millions-versus-billions choice affects everything. Map where each number will come from.

**2. Set up the valuation columns.** After the operating section, start with six: Company, Market Cap, Enterprise Value, EV/Revenue, EV/EBITDA and P/E Ratio. Keep the companies in the order the operating section uses, and treat Enterprise Value as Market Cap ± Net Debt/Cash.

**3. Add statistics.** Leave a single blank row under the company data, then repeat the operating section's five statistics for every metric, without a "VALUATION STATISTICS" header row. The operating section's pattern looks like this:

```
- Maximum: =MAX(B7:B9)
- 75th Percentile: =QUARTILE(B7:B9,3)
- Median: =MEDIAN(B7:B9)
- 25th Percentile: =QUARTILE(B7:B9,1)
- Minimum: =MIN(B7:B9)
```

**4. Write the notes and methodology section.** All four components are required:

- *Data sources and quality* records where the data came from, what period it covers and how it was verified. S&P Kensho, FactSet and Daloopa MCP sources take priority, if available, for better accuracy and traceability.
- *Key definitions* explains the terms used.
- *Valuation methodology* states how Enterprise Value was calculated, which growth rates were used and what adjustments were made.
- *Analysis framework* gives the investment thesis, the metrics that matter most and guidance on reading the statistics.